**Audit log types for the Safety Cases routes**

The Safety Cases API routes on Claude Models on Google Cloud (Anthropic managed) are split between two Google Cloud audit log types. Admin Activity logs record the respond route, `POST /v1/compliance/review/cases/{id}/respond`. Data Access logs record the read routes for cases, notices and items, such as `GET /v1/compliance/review/cases`. Data Access logging is off by default, so those reads are captured only after it has been turned on.